**Does a custom tool always have to be answered from my app server, or can it live next to the sandbox?**

That depends on where the session runs. In Claude Managed Agents (beta), a custom tool is one you define: Claude emits a structured request, and your code carries it out and returns the result. For sessions that run in a self-hosted sandbox, the environment worker can serve custom tools from the sandbox.

Those tools can include wrappers around an MCP server inside your network. If your team runs an internal MCP server for build data, for instance, a custom tool served by the worker can wrap it. This option is tied to sessions in a self-hosted sandbox. The usual way to give an agent an MCP server's tools is the MCP connector.